**Once a customer is approved for Enterprise Frontier Safeguards, are we locked into providing it?**

You aren't. A platform that serves Claude to its own customers can end Enterprise Frontier Safeguards (EFS), currently in beta for customer traffic, for an individual customer. Offboarding involves three kinds of action: moving the customer's traffic, removing the eligibility mark, or deleting the user profile.

The user profile is the API record that lets Anthropic tell that customer's requests apart from yours and from other customers'. The mark is what you set on that profile after checking the customer's eligibility on your own systems. EFS applies to every request in a workspace that has it on, so where the traffic goes matters.